`cmek_key_disabled`, `cmek_key_network_blocked` and `cmek_key_unreachable` are errors that the Claude Messages API can return in a workspace that uses a customer-managed encryption key (CMEK). The first two share a meaning for the workspace: your key management service (KMS) refuses Anthropic. The third, `cmek_key_unreachable`, means something different, namely that Anthropic can't reach your KMS.